**The `owner/repo` form in `claude plugin marketplace add`**

`owner/repo` is the GitHub shorthand that Claude Code's `claude plugin marketplace add` accepts, along with the variants `owner/repo#ref` and `owner/repo@ref`. All three produce a marketplace with the `github` source type, and Claude Code fetches it by cloning the GitHub repository. When a `ref` is included, the clone is pinned to it. Both the owner and the repo must follow GitHub naming rules.

```bash
claude plugin marketplace add owner/repo
claude plugin marketplace add owner/repo#ref
claude plugin marketplace add owner/repo@ref
```